On a home-cleaning marketplace, the support bot's backend looks at a single field to decide whether Claude is waiting on it. That worked until Claude Opus 5.6 began running booking lookups from scripts through programmatic tool calling, which lets code in a code execution container call the app's tools. The feature needs tool version `code_execution_20260120` or later.

Two checks identify paused code on the Claude API. The response has `stop_reason: "tool_use"`, and a `tool_use` block's `caller` names a code execution version:

```json
"caller": {
  "type": "code_execution_20260120",
  "tool_id": "srvtoolu_abc123"
}
```

Together they mean the script is waiting for the client's result. A traditional direct call carries `"caller": {"type": "direct"}` instead. The backend should read `stop_reason` and then inspect `caller` on each `tool_use` block, which separates a pause from a code execution that has completed.